**What the keys at `jwks_uri` contain**

`jwks_uri` points to the key set for ID tokens from signing in with Claude, a Beta Service. Two key types live there: P-256 elliptic curve keys, used for ES256, and RSA keys, used for RS256. Every key is labeled with a `kid` and an `alg`. An ID token's header names the `kid` and `alg` of its signing key, and an app uses those two values to select the matching entry.